Printing batch answers in ID order, such as `classify-0`, `classify-1`, `classify-2`, takes a dict and one sort in Python. Anthropic's example for the Claude Message Batches API fills the dict with outputs, then passes `results.items()` to `sorted()`. The keys come from the results themselves, because each one carries the identifier of its originating request in `custom_id`.

```python
# results maps result.custom_id to the answer text
for custom_id, classification in sorted(results.items()):
    print(f"{custom_id}: {classification}")
```